**I assumed updates replace the whole `injection_location` object, like create does. Must I resend `header` every time?**

There's no need to. On an `environment_variable` credential in a Claude Managed Agents vault (beta), `injection_location` holds two booleans, `header` and `body`, that say where the secret is substituted into outbound requests. An update merges them one at a time. Take a credential with both enabled and send this:

```json
{"injection_location": {"body": false}}
```

Body substitution turns off and `header` keeps its current value of `true`. Only on create does an omitted field inside the object default to `false`. One limit still holds on update: at least one location has to remain enabled, so the same request against a credential whose `header` is already `false` returns a 400 error.